An in-house lawyer at a freight company has never used any of Anthropic's claude-for-legal plugins. He begins with litigation-legal and wants to know where his answers about the company will end up.

The plugin's setup skill, `/cold-start-interview`, checks for a shared company profile at `~/.claude/plugins/config/claude-for-legal/company-profile.md`. Finding none, it treats litigation-legal as the first plugin he has set up. It tells Claude to ask the company questions after the orientation and the quick-or-full fork, which is the choice between a short and a complete setup. The answers are written to the shared profile, following the template at `references/company-profile-template.md` in the plugin root, and the interview then continues with the plugin-specific questions.

The lawyer is told: "I've saved your company profile — the other legal plugins will read it and skip these questions."